**Noun contracts in Claude Code mods**

A mod is a Claude Code plugin whose behaviour lives in a hooks module, a single `register(on, options)` entry that hooks the engine's events as functions `($, e, next)`. The object `$` carries nouns such as `$.env`, `$.store` and `$.clock`, and a mod can add a noun of its own in the `engine.create` fold.

Adding a noun brings ownership of its types. The mod keeps them in one place, its `types/index.d.ts`, known as the noun contract. That file is a declaration file with no imports, and it has two jobs. It exports the types that make up the noun, each named for the noun, and it declares the noun on `EngineInterface` in `claude-code`.

The built-in `telemetry` mod shows the pattern. Its contract, `telemetry/types/index.d.ts`, exports `Telemetry`, `TelemetryLogEntry`, `TelemetryMarkEntry` and the rest of the noun's types, and it declares `$.telemetry`.

A mod declares its noun nowhere else, so the contract is its only declaration. Where an engine has the same noun too, that engine declares its own in `claude-code.d.ts`.

The contract also binds the mod that wrote it. The mod's hooks import the types from the folder:

```ts
import type { Telemetry } from '../types'
```

The value returned by the mod's `engine.create` hook is then checked against the noun's entry on the interface, which for this mod is `EngineInterface['telemetry']`. Because of that check, the implementation cannot drift from what callers read.